A code-review sidebar began hiding duplicated sentences by discarding repeated stream chunks outright. The screen looks right now, but the saved content blocks have gaps in them.

The workaround drops too much. In a Resumable Messages stream (Claude Platform beta, header `resumption-2026-10-08`), a delta, which is one incremental piece of a content block, can carry `replayed: true`. Such a delta needs different treatment in two places. The display skips it if that output has already been shown to the user. The code that assembles the block still applies it, because the block must be built from every delta, replayed or not.

The developer should move the filter into the rendering layer only, and show a replayed delta when its output wasn't displayed earlier.